`.auth(Auth::None)` in Rust is one spelling of the skip-authentication setting in the SDK client for Claude Models on Google Cloud (Anthropic managed). Python calls it `skip_auth`, TypeScript and PHP `skipAuth`, Go `SkipAuth`, Java `.skipAuth()`, and C# `GoogleCloudClientOptions.SkipAuth`. With it set, the client sends no `Authorization` header, which suits requests that pass through a proxy that attaches the token. Combining it with the credential options, such as a token provider or credentials object, isn't allowed.